A customer who wants Anthropic to bill them for the Claude usage in Tines 3B has to meet one condition: Anthropic must bill their Claude Platform organization directly. If it does, they can link that organization inside Tines 3B, the Claude-powered enterprise AI platform. This arrangement is called linked billing, and Tines 3B supports it as a beta.